**Q: What file formats can I get out of a Claude artifact? My team uses Word, Google Slides, and PowerPoint.**

All three are covered. For an artifact made from a template, click "Export." The options depend on what you made:

- **Docs:** Word, PDF, Markdown, and Google Docs.
- **Decks:** PowerPoint and PDF, or straight to Google Slides as editable files.
- **Designs:** .zip, PDF, PowerPoint, or standalone HTML, or straight to another tool.
- **Animations:** MP4 video. These come from the Motion template, in beta on Team and Enterprise plans.

Legacy artifacts, meaning those made in a chat before September 16, 2026, work differently. For those, use the controls at the top of the artifact panel to view the code, copy the content, or download it.